# Video SDK, Meeting SDK or REST: Telling the Zoom Paths Apart

The Video SDK runbook in the partner-built Zoom plugin of Anthropic's `knowledge-work-plugins` repository separates the Zoom Video SDK from the neighboring ways to build with Zoom. It does so at two moments, once when a product is chosen and again when an existing implementation is inspected.

**By intent.** The runbook's selection guardrail assigns each SDK its own job.

| Goal | SDK the runbook names |
|---|---|
| A custom video session that the developer designs | Video SDK |
| Embedding a Zoom-native meeting experience | Meeting SDK |
| Native Zoom meeting UI behavior | Meeting SDK |

**By what the code does.** The runbook's "wrong-path detector" lists signs that an implementation has left the Video SDK flow.

| Sign in the implementation | What the runbook concludes |
|---|---|
| It asks for `meetingNumber` | It is not in the Video SDK flow |
| It uses `join_url` | It is not in the Video SDK flow |
| It creates resources via `/v2/meetings` for its join flow | It is on the REST/Meeting path |

**What the Video SDK path requires.** For a Video SDK MVP (minimum viable product), the runbook asks for three things together. The first is a Video SDK JWT, the token that the app generates on its server. The second is a call to `client.join(topic, ...)`. The third is the media stream lifecycle, in which `getMediaStream()` follows the join.

The join step shows the contrast most clearly. A Video SDK client joins with a topic, while `meetingNumber`, `join_url` and `/v2/meetings` in a join flow all indicate that the project is on a different path.